Suppose a program must run each time Claude is about to use its Write, Edit, or NotebookEdit tool in Claude Code, and a failure of that program must stop the change. An administrator sets this up in the Enterprise Admin Console JSON, for Claude Code 2.1.336 or later, with a hook on the `PreToolUse` event:

```json
{"hooks": {"PreToolUse": [{"matcher": "Write|Edit|NotebookEdit", "hooks": [{"type": "command", "command": "/opt/corp/bin/license-scan", "args": ["--stdin"], "onFailure": "block"}]}]}}
```

The program itself has to be installed on each computer separately.